**Reference: steps and allowed tools in `cancel-ralph.md`**

In the Ralph Loop plugin (`plugins/ralph-loop` in anthropics/claude-plugins-official), a Ralph loop is a cycle in which Claude Code is handed the same prompt again each time it tries to exit. The file `commands/cancel-ralph.md`, described as "Cancel active Ralph Loop", defines the command that stops one. Each action that it asks of Claude lines up with one entry in the `allowed-tools` list of its frontmatter, the settings block that opens the file.

| Order | Action | Matching `allowed-tools` entry |
|---|---|---|
| 1 | Check whether the loop file exists | `Bash(test -f .claude/ralph-loop.local.md:*)` |
| 2 | Read the `iteration:` field | `Read(.claude/ralph-loop.local.md)` |
| 3 | Remove the file | `Bash(rm .claude/ralph-loop.local.md)` |

The check always comes first, and its exact form is:

```bash
test -f .claude/ralph-loop.local.md && echo "EXISTS" || echo "NOT_FOUND"
```

A result of `NOT_FOUND` calls for the message "No active Ralph loop found." A result of `EXISTS` leads to the second and third rows: Claude is instructed to get the iteration number from the file, then run `rm .claude/ralph-loop.local.md`, then report "Cancelled Ralph loop (was at iteration N)". The letter N stands for the iteration value that was read before the removal.

All three tool entries are limited to the path `.claude/ralph-loop.local.md`, and only the `test -f` entry ends in `:*`. Besides the description and the tool list, the frontmatter contains one more line, `hide-from-slash-command-tool: "true"`.